**Our session has already gone through eight workflow runs this week, all finished. Should I rotate to a fresh session before the tenth?**

You don't need to. A Claude Managed Agents (beta) session can start any number of workflow runs over its life. A run is one execution of a multi-agent program that the agent writes. The limit, 10 by default, is on runs open at once, so your eight finished runs don't count. Idle runs do count.

If the agent tries to start another run while the session is at that limit, the server refuses. The agent's tool call gets an error, and you get a `workflow_run.error` event whose `error.type` is `max_workflow_runs_error`. To make room, wait for a run to end or ask the agent to stop one.